The Claude marketplace listing for Vanguard Advisor Tools carries a disclaimer: "Third-party tools are provided for informational purposes only and do not constitute investment advice." The statement appears alongside the description of the connector, which brings Vanguard's model portfolio data, such as expense ratios and asset class, into Claude for advisors to research and compare.